# Design Note: Approvals and Interrupts in a Console for Managed Agents Workflow Runs

This note covers a Python operator console for Claude Managed Agents sessions that use workflow runs. A workflow run executes an agent-written program in the background, with its agents in session threads. The feature is in beta (header `managed-agents-2026-04-01`) on the Claude API, Claude Platform on AWS, and Claude Models on Google Cloud (Anthropic managed).

**Confirmation prompts.** Our agent's built-in and MCP tools ask for confirmation, so the console must respond to each `agent.tool_use` and `agent.mcp_tool_use` event whose `evaluated_permission` is `ask`. A person makes each decision. We rejected blanket approval, because under it the `always_ask` policy would act the same as `always_allow`.

**One call at a time.** The first version handles calls serially, which has two known costs. Other calls sit waiting while the operator considers one. A custom tool call can also close during that period, for instance after an interrupt or once the server archives the thread, and the console may run the tool anyway. Because a late result can be refused, all custom tool answering goes in a `try` block with `except anthropic.BadRequestError`.

**The interrupt button.** An interrupt changes how the console judges completion. Once the operator interrupts, the console disregards idle events for that purpose until it has sent another `user.message` or `user.define_outcome`. Only a `session.status_idle` after that point counts.

**The evaluation panel.** For sessions with a defined outcome, the console should not expect an evaluation to start while a run is open. That holds for a running run and for an idle one. The agent's turn that reads the run's result can start the evaluation, so the panel watches for one after a run ends.